**Older Claude Code on Windows exiting at startup**

On Windows, Claude Code releases earlier than v2.1.219 quit at startup when they were given a Git Bash path that didn't exist. Those releases also ran whatever file existed at the path as the shell, never verifying that it was bash or sh. The path came from the environment variable `CLAUDE_CODE_GIT_BASH_PATH`. In v2.1.219 and newer, a missing or wrongly named file causes the variable to be ignored, Git Bash to be auto-detected, and a warning to be logged that `--debug` shows.